Shared user profiles, which cover more than one end customer, must not carry a promptable offering's traffic when you offer Enterprise Frontier Safeguards (EFS) to your own customers. The rule holds even if one product has both kinds of offering, promptable and non-promptable. A promptable offering uses a single user profile for each end customer, or two if that end customer serves Claude to its own customers.